**Lecture notes: what one request from a Claude support chatbot contains**

Anthropic's car insurance chatbot, written with the Anthropic Python SDK, has a single place where requests are built: the `generate_message` method. The opening call for a customer message passes through it, and so does the follow-up call made after a tool has run.

```python
response = self.anthropic.messages.create(
    model=MODEL,
    system=IDENTITY,
    max_tokens=max_tokens,
    messages=messages,
    tools=TOOLS,
)
```

**Where the values come from.** `MODEL`, `IDENTITY` and `TOOLS` are defined in `config.py` and imported with `from config import IDENTITY, TOOLS, MODEL, get_quote`. `MODEL` is `"claude-opus-5-6"`, and `IDENTITY` serves as the system prompt. Both callers pass `max_tokens=2048` and the entire `session_state.messages` history.

**What `TOOLS` holds.** It is a list of tool definitions, and the example has one. The definition has three keys:

- `name` is `"get_quote"`.
- `description` is "Calculate the insurance quote based on user input. Returned value is per month premium."
- `input_schema` describes the arguments as a schema with `"type": "object"`.

**What the schema asks for.** Five properties appear under `properties`, each with a type and a brief description:

| Property | Type | Description |
|---|---|---|
| `make` | `"string"` | The make of the vehicle. |
| `model` | `"string"` | The model of the vehicle. |
| `year` | `"integer"` | The year the vehicle was manufactured. |
| `mileage` | `"integer"` | The mileage on the vehicle. |
| `driver_age` | `"integer"` | The age of the primary driver. |

None of them is optional, because the schema ends with `"required": ["make", "model", "year", "mileage", "driver_age"]`. The `model` property refers to the vehicle and has no connection to the `model` parameter of `messages.create`, which selects the Claude model.